A gap of $494.25 USD separates the two totals that Anthropic estimates for summarizing 1,000 subleases of 300,000 characters apiece. Actual spending might differ from either number, as output length shifts from one document to another and from one run to the next. The lower estimate, $61.75 USD, belongs to Claude Haiku 5.5 at its long-prompt prices, which apply above 100,000 prompt tokens. The higher one, $556.00 USD, belongs to Claude Opus 5.5.